**Migration plan: changing observability vendors without losing Claude traces**

Our observability contract is ending, and the replacement has to keep receiving OpenTelemetry (OTel) traces of our Claude Messages API requests, tool uses and Claude Managed Agents sessions. An OTel trace is the complete record of one request, divided into steps called spans.

**Step 1: set the entry test.** A candidate qualifies if it accepts the OpenTelemetry Protocol (OTLP). Being one of Anthropic's partners is not a condition, so a vendor outside that list stays in the running as long as it supports OTLP.

**Step 2: collect general observability candidates.** Four named partners go on the sheet, each with its published description:

- Datadog: AI-powered observability and security.
- Dynatrace: observability built for the age of AI.
- Honeycomb: an observability platform for the new shape of software.
- New Relic: an intelligent observability platform.

**Step 3: add the open options.** Our infrastructure group asked for these separately. Three partners are described as open or open source. Elastic is observability built on open source, Grafana Cloud is a fully managed open observability platform, and Langfuse is an open-source platform for agent observability and evaluation.

**Step 4: list what has to be reconfigured.** We use both tracing paths. SDK tracing is set up in code and needs no special permission. API tracing uses a destination added in the Claude Console or with the Admin API, and it requires the Admin permission. It is available on the Claude API, Claude Platform on AWS, and Claude Models on Google Cloud (Anthropic managed).

**Step 5: verify after the switch.** Run one Managed Agents session and one request that uses a client tool through the tool runner. Managed Agents turns come from API tracing and tool runner spans come from SDK tracing, so seeing both in the new platform confirms both paths.